**Q: A Notion block came back with parent type `block_id`. Means it's nested inside another block?**

Correct. In the Notion API reference from the notion-api skill in Anthropic's claude-tag-plugins repository, this parent shape is used for a block nested under another block:

```json
{"type": "block_id", "block_id": "..."}
```

Nesting shows up in block types that accept children. A nested `bulleted_list_item` makes a sub-item, a `toggle` hides or shows its children, and a `table` holds `table_row` blocks. To read nested content, call `GET /blocks/{id}/children`, which lists direct children only, and recurse on any block with `has_children: true`.